**The Enterprise Admin Console and the model catalog**

The Enterprise Admin Console, when it supplies the configuration of Claude Desktop on third-party (3P), offers no way to turn off the model catalog fetch or to use a mirror. The model catalog is the signed catalog that labels the model picker. In Claude Desktop 20.10192.0 or later, a console-configured app fetches it; before that version, such an app never does. Whatever the console's settings say about a model takes priority over the catalog. Organizations that don't use the console can turn the fetch off or use a mirror.